The pitch-deck skill of Anthropic's Pitch Agent plugin says in its formatting standards to avoid unstructured text dumps on slides and to break content into scannable bullet points. Its illustrative correct structure puts a bullet symbol before each category and indents the parenthetical examples on the line below:

```
✓  Consumer mobile and web language learning apps
   (Duolingo, Babbel, Memrise, Busuu)
✓  B2B enterprise language training platforms
   (goFLUENT, Speexx, Learnship)
✓  Online tutoring marketplaces
   (italki, Preply, Cambly)
```